**Four wrong assumptions about Managed Agents vaults**

Vaults store per-user credentials that Claude Managed Agents sessions reference by ID. The feature is in beta and requires the header `managed-agents-2026-04-01`. Each assumption below sounds plausible and leads to a bug.

**"Without a credential, the agent skips the MCP server."** It does not. MCP credentials are matched on `mcp_server_url`. If none in the session's vaults matches, the connection goes ahead unauthenticated, and a server that requires authentication makes it error.

**"Updating `injection_location` replaces the whole object."** This setting on environment variable credentials chooses where the secret is substituted in outbound requests, using the booleans `header` and `body`. Updates merge per field. On a header-only credential, `{"injection_location": {"body": true}}` enables the body and leaves `header` on. Creation behaves differently: there, an omitted field inside the object defaults to `false`. A session already in progress needs no restart. It takes the change as it would a rotated secret and applies it to later outbound requests.

**"Deleting a vault sends a single webhook."** It sends `vault.deleted` and also a `vault_credential.deleted` for each credential the vault held. The credential event is the same one that fires when you delete a credential by itself.

**"A failed OAuth refresh always means the user must log in again."** The `mcp_oauth_validate` operation checks an `mcp_oauth` credential and returns a `status`. When that status is `unknown`, the failure was temporary, such as a 5xx response, a 429 or a network failure, and the correct response is to wait and retry. When it is `valid`, the token works and nothing needs doing. Re-authorization is the response to `invalid`.